An administrator at an engineering firm blocked the Claude Office add-in from running on documents with one sensitivity label. During testing, a colleague opened a blank presentation, attached one of those documents to the conversation, and the upload went through.

In the add-in's `access_policies` setting, a statement does exactly what it says and implies nothing more. Denying `addin.access` on `open_file` does not stop that document from being uploaded into a different document, and an upload rule does not stop the add-in from running on it. Blocking a label in all its forms takes two statements, one per resource type:

```json
[
  { "effect": "deny", "action": "addin.access",
    "resource": { "type": "open_file",
      "identifiers": [{ "type": "mip_label_guid", "equals": "<guid>" }] } },
  { "effect": "deny", "action": "file.upload",
    "resource": { "type": "uploaded_file",
      "identifiers": [{ "type": "mip_label_guid", "equals": "<guid>" }] } }
]
```

The first covers the open document, and the second covers attachments.